Three things go into a Claude API request for a summary of an ongoing chat. The first is the conversation exactly as it stands at that point. The second is a beta header with the value `compact-2026-09-04`, which later requests carrying the returned signed block also need. The third is the instruction to summarize, written as `"compaction": {"type": "summarize"}`. A request built from these parts triggers on-demand compaction, which is a beta feature.